A sandbox pod is the place where tool work happens in a Kubernetes deployment of self-hosted Claude Managed Agents. There is one such pod per session, and inside it a worker runs the agent's shell and file tools. The pods are handed out by the dispatcher, a component that polls the server for work. Both the dispatcher and the sandbox pods belong to the `cma-sandboxes` Helm chart, which runs them in the namespace `cma`.